`get_prompt` is the method that a Python MCP (Model Context Protocol) client uses to retrieve one specific prompt from an MCP server, with arguments interpolated into it. It takes the prompt name and a dictionary of string keys and string values, forwards both to the session's `get_prompt` method, and returns the messages from the result:

```python
async def get_prompt(self, prompt_name, args: dict[str, str]):
    result = await self.session().get_prompt(prompt_name, args)
    return result.messages
```